A caterer keeps her books in Zoho Books but has never linked the account to Claude. The month has ended, her accountant is waiting, and she asks what she needs to hand over so the close can go ahead.

Three files make up the request. When no Zoho Books connector entry works, the month-end-prep skill in Anthropic's small-business plugin tells Claude to ask the owner for these exports:

1. The **Profit and Loss** report.
2. The **Account Transactions** report, covering all accounts for the month.
3. The **bank statement**.

The skill's Zoho Books reference files this path under "graceful degradation": the close works from files the owner supplies in place of live reads. The number of uncategorised bank transactions is handled apart from these three, since it comes from the Banking screen in Zoho Books.